**Where does `rendered.yaml` come from? I need to change a value on a Claude Enterprise MCP tunnel that was deployed with `kubectl apply`, and I was about to hand-edit that file.**

It is the output of rendering the tunnel's Helm chart, so make your edit in `values.yaml` and render again. From the directory that holds `values.yaml`, use the chart version and digest that you verified:

```bash
helm template mcp-tunnel \
  oci://us-docker.pkg.dev/anthropic-public-registry/charts/tunnel:<chart-version>@<chart-digest> \
  -n mcp-tunnel \
  -f values.yaml > rendered.yaml
```

Deploy the result with `kubectl apply -f rendered.yaml`, or through Kustomize. Then watch the rollout with `kubectl -n mcp-tunnel rollout status deployment/mcp-tunnel`, followed by `kubectl -n mcp-tunnel get pods -l app.kubernetes.io/component=gateway`. An edit to a `networkPolicy` value reaches the running pods immediately, so check it before applying.